An accounting-software startup is reviewing three Claude features to see which could outgrow the context window: a one-shot invoice labeler, a bookkeeping chat that owners keep open all quarter, and an agent that chases mismatched ledger entries through dozens of tool calls.

Threshold compaction, a beta feature in which the API automatically summarizes older context once input tokens reach a threshold, is ideal for two kinds of work. The first is chat-based, multi-turn conversation where users stay in one chat for a long time, which describes the bookkeeping chat. The second is task-oriented prompts needing a lot of follow-up work, often tool use, that might exceed the context window, which describes the ledger agent. The single-turn labeler fits neither description.

For those two features, the team adds the beta header `compact-2026-01-12` and a `compact_20260112` edit in `context_management.edits` to their Messages API requests.